A contractor maintaining a board-meeting minutes summarizer tried to disable agent-written background scripts by adding a line to `.env`, and now wants a way to tell whether anything changed.

That is the wrong file. On self-hosted Claude Managed Agents, the server-wide switch for dynamic workflows (beta), in which an agent's script starts many agents, goes in the YAML settings file:

```yaml
workflows:
  enabled: false
```

After saving, apply the change. To test it, try to create an agent with this multiagent configuration:

```json
{ "type": "multiagent_20261001", "workflows": { "type": "enabled" } }
```

With the feature off, the server answers with a `400` error whose message includes `this server runs no workflows`.

Beforehand, owners of `multiagent_20261001` agents should turn workflows off in their agents' settings, because sessions cannot start with an agent that still has them. Runs already open keep going.